**Matching the URL that users type into Claude**

The URL that a person enters in Claude to connect a remote MCP server has to reappear, unchanged, in the server's OAuth discovery document. An exact match is required, which includes the path after the hostname when the server URL has one. The document in question is the protected resource metadata, which Claude uses to find the authorization server, and the field that must hold the URL is `resource`. Developers should set it by looking at the address their users actually enter.